The architect of a logistics-planning product built on Claude is drafting a rollout plan. Her first idea is to have every shipping client bring its own storage and encryption key for safety data.

For Enterprise Frontier Safeguards (EFS), in beta for customer traffic on Claude Platform, Anthropic recommends the opposite default. The company serving Claude should hold the key and bucket, except where a customer needs its own. The bucket receives Sealed Safety Data, meaning encrypted copies of prompts and responses, and the optional customer-managed key encrypts a workspace's data.

Two further things depend on who holds them. One is whom a key or bucket failure affects. The other is whether a customer might see parts of the company's prompts. The architect's revised plan keeps both with her company and treats client-held storage as the exception.